The extractor and analyzer agents in the knowledge-wiki quickstart (anthropics/claude-quickstarts, `managed-agents/knowledge-wiki`) read the whole document corpus, and they make up most of the cost. Both run on `claude-haiku-5-5` by default. The extractors' model can be overridden with `COOKBOOK_BUILD_MODEL`, which also covers the resolver, and the analyzers' model with `COOKBOOK_CONSOLIDATE_MODEL`, which also covers the organizer.